A choir director's sheet-music organizer keeps files on Claude Platform, and its developer has to put one of them into a folder on the rehearsal laptop. She has the file's ID and a Node.js script but no code yet that ends with bytes on disk.

The Claude API TypeScript SDK covers this with the Files API's download method, in three steps. First, await `client.files.download(fileId)`, which gives back a response. Second, read the response body with `response.arrayBuffer()` and wrap the result in a Node.js `Buffer`. Third, pass that buffer to `fs.promises.writeFile`.

```typescript
import Anthropic from "@anthropic-ai/sdk";
import fs from "fs";

const client = new Anthropic();

const response = await client.files.download("file_011CNha8iCJcU1wXNR6q4V8w");
const content = Buffer.from(await response.arrayBuffer());
await fs.promises.writeFile("output.txt", content);
```

No beta header is sent. The code needs `@anthropic-ai/sdk` 0.119.0 or later, and the Files API is not offered on Amazon Bedrock or Google Vertex AI.